`workflow_run.status_running` has two triggers in Claude Managed Agents (beta). The first is the moment a dynamic workflow run starts to execute, which can come a while after `workflow_run.created`. The second is each resume after a pause at the session budget, the spending cap set when the session is created. One case is uncertain: a resume that follows an interrupt might not send the event. Its payload identifies the run by `workflow_run_id`.